A woman in Busan runs a small online shop for handmade stationery on Cafe24 (카페24), a platform for online shopping malls. Plenty of people visit, but few of them buy, and she would like help from Claude that works in Korean and is built around her platform.

The Claude marketplace lists a plugin made for this goal. Its title is "카페24 매출·전환율 개선 스킬 - Automations.app", which translates as Cafe24 sales and conversion rate improvement skills. Automations.app made it, and it is marked "Anthropic verified". According to its listing, the plugin is a set of 10 Korean-language skills whose purpose is to improve the sales and conversion rate of Cafe24 malls, the conversion rate being the share of visitors who go on to buy. She can find the entry at https://claude.com/marketplace/plugins/24-automations-app.